Career coaches reviewing a Claude-based résumé feedback tool ask what a score of 7 for "actionable" means. They also find the web search column pointless, since the tool never searches. The developer has been answering both points by email.

Two optional top-level fields of the hillclimb `state.json` cover them. `metrics_md` is a string that holds a free-text grading rubric in markdown. `perf_fields` is an array of `PerfField` objects that chooses the runtime fields shown in the report:

```json
{
  "metrics_md": "**actionable**: names a specific edit",
  "perf_fields": [{ "id": "cost_usd" }, { "id": "latency_s" }]
}
```

When `perf_fields` is omitted, the renderer uses the default set: `cost_usd`, `in_tokens`, `out_tokens`, `web_searches`, `tool_calls` and `latency_s`. The built-in adapter passes `perf_fields` through from `.claude/hillclimb/<flow>/_state.json`, so changing the columns needs no custom adapter.